`build-zoom-meeting-sdk-app`, the Meeting SDK reference skill in the partner-built Zoom plugin for Claude, routes to platform guides for the Zoom Meeting SDK. The guides cover Android, iOS, macOS, Unreal Engine, Linux, React Native, Electron, Windows and Web. The Web guide, `web/references/web.md`, handles both Component View (a meeting embedded in a div) and Client View (Zoom's full-page UI).